**What learners build in AI Fluency for Scientists**

In AI Fluency for Scientists (beta) on Claude Academy, learners build three things:

- A workspace where Claude already knows their research, so they stop explaining it.
- An agent that finds new papers in their field and reports to them every week.
- A five-task benchmark that shows whether a new model is better at their work.